**Do repo-loaded skills get triggered differently from uploaded ones in Claude Managed Agents? I'd expect Anthropic's built-ins to be automatic and mine to need an explicit call.**

There is no such split. In Claude Managed Agents (beta), every skill works the same way: the agent uses it automatically when it is relevant to the task. That holds for Anthropic's pre-built skills (`pptx`, `xlsx`, `docx`, `pdf`), for custom skills that you upload to your workspace, and for skills loaded from a GitHub repository mounted on the session. Only the delivery differs.

Take care with the repository route. Those skills are agent instructions that load at session start without a review step, so mount only repositories you trust. Discovery runs in cloud sandboxes, and it needs the agent's `read` tool enabled.